Reviews are done, and Elena wants all her colleagues at the logistics firm to use the brand setup she built in Claude. In the **Share** panel of her design system (the page of brand colors, type and components), two options are grayed out: **Anyone at [your organization]** and **Default design system**.

Both options are for owners of the organization, and Elena isn't one. Here is the route:

1. She invites an owner of the organization from Share and gives them Owner access to the design system.
2. In Share, that owner sets the audience to Anyone at [your organization] and confirms.

After that, the design system is in every teammate's + > Design system menu. The same owner can also set the default if she asks. Claude's design systems are in beta on Pro, Max, Ultra, Team and Enterprise plans.